**When would I write a hook as a function in my code instead of putting it in settings.json? (Claude Agent SDK, Python)**

Write it as a function when the logic is specific to your application, when you need to return a structured decision, or when the hook has to integrate with your own process. The Claude Agent SDK calls these programmatic hooks: callbacks passed to `query()` that run in your application process. This Python callback returns a structured denial for `rm -rf`:

```python
from claude_agent_sdk import ClaudeAgentOptions, HookMatcher

async def audit_bash(input_data, tool_use_id, context):
    command = input_data.get("tool_input", {}).get("command", "")
    if "rm -rf" in command:
        return {
            "hookSpecificOutput": {
                "hookEventName": "PreToolUse",
                "permissionDecision": "deny",
                "permissionDecisionReason": "Destructive command blocked",
            }
        }
    return {}

options = ClaudeAgentOptions(
    hooks={"PreToolUse": [HookMatcher(matcher="Bash", hooks=[audit_bash])]},
)
```

Filesystem hooks in `settings.json` fit better when CLI and SDK sessions should share them. The two types run side by side.